**Pay-as-you-go and provisioned throughput by endpoint type**

Pay-as-you-go traffic is accepted on every endpoint type of Claude Models on Google Cloud (Google managed): global, multi-region and regional. Provisioned throughput has to be checked model by model. To see which endpoint types offer it for a given model, open that model's page from "Anthropic's Claude on Google Cloud models" in Google Cloud's documentation.